**SEP-3398: six-month cadence and eight-month cycles**

SEP-3398, titled Release Cycle Updates, is a Process proposal for the Model Context Protocol (MCP), created on 2026-09-17 and accepted on 2026-10-14. It sets MCP specification releases six months apart, generally on the last Tuesday of March and September, reasoning that a regular cadence gives implementers a dependable planning horizon. Each release gets an eight-month cycle, so roadmap planning for the following release overlaps stabilization of the current one by two months. One release can finish while priorities for the next are prepared.